Opening a second Zoom WebSocket connection on the same event subscription closes the first one. The limit is one open connection per subscription at any time, so two clients cannot hold connections to the same subscription simultaneously. The warning is stated in `setup-zoom-websockets`, the WebSockets reference skill of the Zoom plugin in the `anthropics/knowledge-work-plugins` GitHub repository, which labels it the single connection limit.